**Cutting off access at the right level**

Craig, an IT manager at a property firm on Claude Team, discovers that staff have been using Claude with Teams chats in a way nobody approved. He needs to decide how much to shut off.

Access to the Microsoft 365 connector can be revoked at four levels:

- **Individual:** a user disconnects via Customize > Connectors.
- **Admin:** on Team and Enterprise plans, an Owner disables the connector in Claude organization settings, which affects all team members.
- **Permission:** specific permissions are revoked in Microsoft Entra Admin Center.
- **Tenant:** all permissions are revoked in Microsoft Entra Admin Center.

For a problem limited to chats, Craig can work at the permission level and revoke only the chat permissions, such as `Chat.Read`. To stop the whole team at once, he asks an Owner to disable the connector.